**The Claude Science desktop app is a local application**

The Claude Science desktop app, now closed, runs locally and has no public URL. Each platform opens it from the application itself. Windows launches it from the Start menu into its own window. Linux uses the `claude-science` command and shows the app in a browser tab. On macOS it starts from Applications or the Dock and appears in a browser tab, or in its own window once an update has switched it over. When it runs on a remote Linux server, an SSH tunnel carries the sign-in link to your browser.